**Review of a stalled test run: Okta tokens for the Claude API**

This illustrative write-up follows a team connecting an indexing job to the Claude API with Workload Identity Federation, where a JSON Web Token (JWT) issued by Okta is exchanged for a short-lived Anthropic access token. Two mistakes held up the first attempt.

**Finding 1: no granted scope.** The job's `client_credentials` request named no scope, and Okta rejects such requests unless they include a granted one. The repair had three parts: a scope named `anthropic.access` on the custom authorization server, an access policy on that server with at least one rule letting the service app request it, and `scope=anthropic.access` in the request itself.

**Finding 2: the wrong server.** The job's configuration pointed at `/oauth2/v1/token`. A path with no authorization server ID is the token endpoint of the Okta org authorization server. Okta does not publish signing keys for tokens issued directly by that server, so an external party such as Anthropic has nothing to validate them with. The job had to move to a custom authorization server, a category that includes `default` and that depends on API Access Management being enabled in the Okta organization.

**Resulting registration.** The federation issuer, Anthropic's record of the Okta server, takes the custom server's URL in the form `https://<your-domain>.okta.com/oauth2/<auth-server-id>`:

```json
{
  "name": "okta-prod",
  "issuer_url": "https://acme.okta.com/oauth2/aus1a2b3c4d5e6f7g8h9",
  "jwks": { "type": "discovery" }
}
```

Had the team used the built-in default server, the path would have been `/oauth2/default`.